**A file or artifact in the side panel keeps an MCP App view inline**

Suppose a user on the web or in Claude Desktop is reading an artifact in Claude's side panel, and Claude then calls a tool from your connector. Your MCP App's view, the rendered instance of its UI, stays in the conversation and doesn't take over the panel. An open file or another connector's view has the same effect. This holds even though your server requested the panel through `preferredDisplayMode`, the field in `_meta.ui` of the view's `ui://` resource, with the value `fullscreen`.